# How to fetch and read an organization's security posture with curl

This procedure calls the security posture endpoint of the Claude API's Compliance API. The Compliance API must be enabled for the API key's parent organization; otherwise the request returns 400.

**1. Send the request.** Put the organization's UUID in `ORGANIZATION_ID`. The Compliance API key travels as a Bearer token in the `Authorization` header.

```bash
curl https://api.anthropic.com/v1/compliance/organizations/$ORGANIZATION_ID/security_posture \
    -H 'anthropic-version: 2026-10-21' \
    -H "Authorization: Bearer $ANTHROPIC_COMPLIANCE_API_KEY"
```

Leaving out `anthropic-version` produces a 400, and so does adding any query parameter.

**2. Look at the top level.** A 200 body has five fields: `comments_status`, `controls`, `evaluated_at`, `organization_id` and `type`. The `type` is always `"security_posture"`. The `organization_id` string is the organization's UUID, and `evaluated_at` is a date-time string such as `"2025-03-12T18:22:41.123456Z"` that states when every control was evaluated.

**3. Read a control.** The documented example control is single sign-on, shown here without its `attestation` object:

```json
{
  "id": "sso_enabled",
  "current_value": "On",
  "desired_state": "On",
  "display_name": "Single sign-on (SSO)",
  "rating": "passed",
  "section": "identity_access",
  "setting_name": "sso_enabled",
  "status": "passed"
}
```

**4. Trace the control to its setting.** The `setting_name` field holds the `name` of the entry in the organization's effective settings that this control reads. Here the entry is named `sso_enabled`, which happens to be the same string as the control's `id`. Use `setting_name` for the lookup and handle null, because a control that reads no such entry has a null `setting_name`.